The "We Are / We Are Not" table printed in the Brand Voice plugin's voice-constant-tone-flexes reference is an illustrative example only. It pairs brand traits with boundaries, such as Confident versus Arrogant and Direct versus Blunt or aggressive. During enforcement, the plugin's brand-voice-enforcement skill tells Claude to use the "We Are / We Are Not" table from the user's own brand guidelines instead of this sample.